**Can I export the `ant` variables in every shell and forget about them?**

*To save typing, I'd like `ANTHROPIC_BASE_URL` and `ANTHROPIC_API_KEY` set everywhere for my self-hosted Claude Managed Agents Compose stack. Any downside?*

Yes, so limit them to a terminal reserved for the `ant` CLI. There, `ANTHROPIC_BASE_URL` is the local server's address, and `ANTHROPIC_API_KEY` holds the server API key, not your Claude API key:

```bash
export ANTHROPIC_BASE_URL=http://127.0.0.1:8400
export ANTHROPIC_API_KEY=$(grep '^CMA_SERVER__API_KEY=' .env | cut -d= -f2)
```

If `docker compose up` runs in a terminal with these variables set, Compose passes them to the server. The server then calls itself instead of the Claude API. Run `docker compose` commands in a separate terminal where the two variables aren't set.